A tech lead at a game studio has four complaints about long coding sessions with Claude. He wants dedicated attention on testing, side work clutters the main thread, jobs run one after another, and some checks shouldn't be able to alter files.

Anthropic's March 5, 2026 guide "Skills explained" recommends subagents for each of these. Subagents are specialized AI assistants with their own context windows, system prompts and tool permissions, available in Claude Code and the Claude Agent SDK. Task specialization covers code review, test generation and security audits. Context management keeps the main conversation focused while specialized work is offloaded. Parallel processing lets multiple subagents work on different aspects simultaneously. Tool restriction limits specific subagents to safe operations, with read-only access as the guide's example. The lead's four complaints line up with those four uses.